# Decision Guide: Choosing Modules in the Corporate-Legal Cold-Start Interview

Part 0.5 of the `/cold-start-interview` skill, in the corporate-legal plugin of Anthropic's `anthropics/claude-for-legal` repository, takes 1–2 minutes and asks which of four modules belong to your regular work. A module is a practice area with its own interview and its own part of your practice profile.

**Select M&A** if you work on deals: buying, selling, investing or divesting business units.

**Select Board & Secretary** if you handle board meeting prep, minutes, resolutions or committee management.

**Select Public Company** if your work covers SEC reporting, the disclosure committee, §16 filings or insider trading.

**Select Entity Management** if you look after subsidiary management, registered agents, the cap table or annual filings.

You answer with the numbers that apply, 1 to 4 in the order above. The skill observes that choosing more than one is common and that all four is not unusual for a GC.

Your selection decides which sections are built in the practice profile and which skills become active. Claude skips the interviews for unselected modules entirely, so a user who picks only M&A never sees the board, public company or entity management questions.

A module that you leave out can be added afterward:

```
/corporate-legal:cold-start-interview --module [name]
```

Some of the config is already settled before you choose. After Part 0, the skill has Claude write `## Who's using this`, `## Available integrations` and `## Outputs` immediately after the first section of the config, per the template. Those three sections govern the work-product header and feature-fallback behavior across every skill in the plugin.